An online game studio posts a message to its operations channel whenever someone edits the list of sites that Claude can call from Slack. The messages currently say only "something was edited", and the team wants them to say "this host was added".

For Claude Tag, whose API is a beta limited to Claude Enterprise organizations, the Activity Feed supplies the material, but the developer computes the difference. The events `ccr_agent_proxy_rule_created` and `ccr_agent_proxy_rule_updated` each describe a domain entry as it stands after the change. To see what changed, take the new event, find the previous event that has the same `rule_id`, and compare the two. If `hosts` in the newer event holds a name that the earlier one lacks, the notifier can report that name as added. Storing the latest event for each `rule_id` gives the notifier something to compare against.